Dimming the lights succeeds silently. In a home-theater control app, that function returns an empty string, while "list devices" returns several lines, and the developer wants one way to report both to the agent.

Claude Managed Agents (beta) takes the output of a custom tool, meaning one that the application runs, as content blocks. In the C# SDK, the `Content` of a `BetaManagedAgentsUserCustomToolResultEventParams` holds a `BetaManagedAgentsTextBlock` with the tool's text. When that text is null or empty, substitute "(no output)".

```csharp
string text = RunCustomTool(call.Name, call.Input); // the app's own runner
var result = new BetaManagedAgentsUserCustomToolResultEventParams
{
    CustomToolUseID = call.ID,
    Content = [new BetaManagedAgentsTextBlock { Text = string.IsNullOrEmpty(text) ? "(no output)" : text }],
    IsError = false,
};
await client.Beta.Sessions.Events.Send(session.ID, new() { Events = [result] });
```

The device list passes through unchanged, and the dimmer's reply reads "(no output)".